**Self-test: five questions on ending Enterprise Frontier Safeguards**

Each question concerns a platform on Claude Platform that is ending Enterprise Frontier Safeguards (EFS) for a customer.

**1. Put these in order: reroute the requests, ask the customer, check for refusals.**
Checking comes first. The platform reviews how to serve customers without EFS, because the workspace without EFS can also refuse the customer's requests once their approval ends. Asking comes second and applies if the customer holds their own bucket. Rerouting comes last.

**2. Where can the eligibility mark on the user profile be removed, and when?**
In the Claude Console, by turning off **EFS eligible**, or through the API with the same request that removes the mark for zero data retention (ZDR). Removal follows the traffic move and is skipped for customers who will be served with ZDR.

**3. Ten minutes after removal, the profile's `programs.efs` field still has a value. What follows?**
Some EFS features might still be in effect, so the platform contacts its Anthropic account team. One exception exists: the field can keep or regain its value if Anthropic also approved the customer's own application.

**4. When deleting a user profile with a linked workspace, why must Safety Cases close before archiving?**
Archiving detaches the bucket, and Anthropic might not read a response after that. The platform therefore stops every request carrying the user profile ID, has the customer answer open Safety Cases, and waits for them to close.

**5. The profile is deleted. Can the customer revoke Anthropic's access to their bucket?**
Not as the next step. The customer keeps the bucket, any key, and Anthropic's access to both, and the platform speaks with its Anthropic account team before that access is removed.